To save time on a rollout of Claude Desktop on third-party (3P), a new administrator plans to allow `/Users` on every Mac and mark it read-only, reasoning that nothing can go wrong if nothing can be changed. That plan has two gaps. The home folder holds credentials and shell startup files, and Claude can read every folder listed in `allowedWorkspaceFolders`, whatever `mode` the entry sets. In addition, setting `mode` to `ro` on a home folder keeps Claude from changing it in tasks in the Claude tab, but not in Code sessions.

The managed setting should list the folders that users work in, rather than the home folder or a folder that contains it, such as `/Users`:

```json
["~/Documents/Claude"]
```